An engineer at an equipment maker, Henrik, has hundreds of service manuals. His workaround is to search them himself and paste likely passages into each prompt, and he wants software to do the finding.

The technique is Retrieval Augmented Generation (RAG), in which relevant text is retrieved and given to the model. The Claude Academy course "Claude on Google Cloud" has a module named after it. Its lessons begin with text chunking strategies and text embeddings, then present the full RAG flow and how to implement it. Later lessons add BM25 lexical search, a multi-index RAG pipeline, reranking results and contextual retrieval. Henrik can build the basic flow first and take the later lessons as refinements. The course runs on Google Cloud's Vertex AI with Claude Haiku 4.5.